**Q: What triggers automatic server certificate renewal in a Claude Enterprise MCP tunnel install, and does it call out to Anthropic?**

Remaining lifetime triggers it. On installs that use the setup token or "Your own CA" option, a renewal runs daily, and when 30 days or less remain it signs a new server certificate with the install's certificate authority (CA). No token or API call is involved, and that install's proxy doesn't need a restart.

Be aware that renewal doesn't look at the CA's own expiry date. Check that date separately on the tunnel's page in claude.ai. Installs with your own server certificate, including every `kubectl apply` install, are outside this process, and you renew those certificates yourself.